**Comparison: how provider and format decide the fix for failing long replies**

When a self-hosted Claude Managed Agents server fails only on long replies, the repair depends on whether replies stream through the model gateway. The configuration answers that question.

| Configuration | Do replies stream? |
|---|---|
| A provider other than `gateway` | Yes |
| `gateway` provider, `streaming` on | Yes |
| `gateway` provider, `streaming` off | No |
| `gateway` provider, `bedrock-invoke` or `vertex-raw-predict` format, `streaming` left at its default | No |

The last row is easy to miss, because nobody has to disable anything. The `streaming` setting starts out off for those two formats.

A different server limit applies to each side:

| | Streaming | Not streaming |
|---|---|---|
| Limit | `limits.stream_idle_timeout` | `limits.model_call_timeout` |
| Default | 5 minutes | 20 minutes |
| First fix | Disable buffering in the gateway | Raise gateway and proxy read timeouts to match the limit |

On the streaming side, a gateway that buffers holds the reply back. Past `limits.stream_idle_timeout`, the server retries until the turn fails, and each attempt might be billed. Turning streaming off is the fallback for a gateway whose buffering can't be disabled.

Consider two servers with the same symptom. One uses a provider other than `gateway`, so it streams, and its operator should disable the gateway's buffering. The other uses `gateway` with `vertex-raw-predict` and an untouched `streaming` setting, so its operator should raise the read timeouts of the gateway and its proxies.